**Q: I set `ANTHROPIC_CUSTOM_MODEL_OPTION` to `my-gateway/claude-opus-5-5`, but it's missing from `/model` and `--model` refuses it. We do restrict models with `availableModels`. Related?**

Yes. When `availableModels`, Claude Code's model allowlist, is set, the custom model ID must be included in it. Otherwise Claude Code filters the custom entry out of the picker and rejects a `--model` selection of it, like any other excluded model.

Adding the ID has a side effect to plan for. A custom ID that embeds a family name, as `my-gateway/claude-opus-5-5` does with Opus, counts as a specific entry for that family and disables the family's wildcard. List the versions you intend to keep selectable alongside the custom ID.